**Q: Am I right that the FX carry workflow in the LSEG Financial Analytics Plugin takes volatility into account as well as spot and forwards?**

Yes. The `/analyze-fx-carry` command evaluates FX (foreign exchange) carry trade opportunities with four inputs: spot, forwards, the vol (volatility) surface and historical context. Volatility also appears in the plugin's `fx-carry-trade` skill, which supplies the domain knowledge: it covers carry mechanics, carry-to-vol ratios, and carry dynamics for both G10 and EM (emerging market) currencies. The plugin is partner-built and lives in Anthropic's anthropics/financial-services repository.